A grant administrator assembling a proposal spots a reference that looks oddly laid out. An assistant generated the bibliography, and she wants to trace what produced that entry and which style was applied before she changes anything.

If the citation came from Scholar Sidekick, an MCP plugin in the Claude marketplace, there is a record to consult. Each formatted response carries a provenance metadata block, meaning information about where the output came from. The block has four fields:

- `formatter`
- `styleUsed`
- `requestId`
- `warnings`

The block is included so that users can see exactly which engine produced each citation. Since the plugin formats citations in 10,000+ CSL styles, the administrator can compare `styleUsed` with the style she wanted. She can also read `formatter` and `warnings` for the response that contained the odd entry.